Two different protections are easy to confuse in a Claude app eval built with the Claude API skill. Security for unattended hillclimb rounds rests on the allowlist entry that permits the runner command. Noticing edits is a narrower job, limited to digested files: a changed dependency under `node_modules/` goes unseen, and so does a helper file that nobody added to `harness_paths` in `_state.json`. That narrower change detector is the harness sha checked by the harness-integrity gate in `runner-scaffold.mjs`.